The clinical-trial-protocol skill in Anthropic's anthropics/healthcare repository closes its step on IND (investigational new drug application) requirements for drugs and biologics with four items for Claude to document. They are the IND submission strategy, including Type A/B/C meeting needs; a clinical hold risk mitigation plan; relevant CFR citations, namely 21 CFR 312 for the IND; and compliance with ICH guidelines E6 (GCP, good clinical practice), E9 (statistics) and E10 (control group).